A developer on a smart-thermostat cloud service has flattened everything Claude returns into top-level keys such as `error_code_1` and `error_detail_1`, assuming that the answer could not contain objects inside objects. Extra code rebuilds the nesting afterward.

Flattening is unnecessary with Claude structured outputs, the feature that makes a response follow a JSON schema. In the Anthropic Python SDK, the Pydantic model passed as `output_format` to `client.messages.parse()` can use other `BaseModel` classes as fields or as list items:

```python
from pydantic import BaseModel


class Payload(BaseModel):
    message: str


class APIError(BaseModel):
    code: str
    detail: str


class Metadata(BaseModel):
    request_id: str


class APIResponse(BaseModel):
    status: str
    data: Payload
    errors: list[APIError] | None = None
    metadata: Metadata
```

`Payload` and `Metadata` are nested as single fields, while `APIError` is the item type of the `errors` list. Only the outer class is passed, as `output_format=APIResponse`.